Installing the Claude GitHub App, selecting repositories, picking how thorough reviews should be (the review level), and deciding when reviews run are the setup steps that get Claude reviewing a team's GitHub pull requests. The person who carries them out is an Owner or Claude Ship admin of the Claude organization, and the feature they enable is Code Review, available on Team and Enterprise plans.